Pulling per-user activity from a shell takes two prerequisites in the Claude API: the organization must be on a Claude Enterprise plan, and the API key must hold the `read:analytics` scope. With that key stored in `ANTHROPIC_API_KEY`, this command sends it as a Bearer token:

```bash
curl https://api.anthropic.com/v1/organizations/analytics/users \
    -H 'anthropic-version: 2026-10-21' \
    -H "Authorization: Bearer $ANTHROPIC_API_KEY"
```

The request reaches the beta endpoint named List User Activity, `GET /v1/organizations/analytics/users`.